**Making up lost seconds on a retry**

Callers to a taxi dispatch line wait while Claude drafts each reply. When a request to claude-opus-5-5 is refused and has to be resent elsewhere, the wait grows, so the developer proposes adding `speed: "fast"` to every retry to win time back.

If the retry carries a fallback credit token, that isn't allowed. Fallback credit is the Claude API beta in which a refusal returns `stop_details.fallback_credit_token` for use on a fallback model, and it treats `speed: "fast"` as removable but never addable. Three cases cover it:

- The refused request had no `speed: "fast"`: the retry can't have it either.
- The refused request had it and the fallback model has fast mode: keep it or drop it.
- The refused request had it and the fallback model lacks fast mode: drop it.